**Q: What's supposed to happen if participant information leaks during a trial? I'm reading a draft made with the clinical-trial-protocol skill and want to know what it should say.**

Anthropic's clinical-trial-protocol skill, from the anthropics/healthcare GitHub repository, addresses confidentiality breaches in protocol Section 10.3, Confidentiality and Privacy, with three actions.

First, the breach is reported to the sponsor, to the IRB (institutional review board), and to participants if identifiable. Second, mitigation measures are implemented. Third, the breach is reported to the relevant authorities, which differ by regime: OCR (the Office for Civil Rights) for HIPAA, and the supervisory authority for GDPR.